**Q: I haven't linked QuickBooks, PayPal or Square. I figure the content-strategy skill either won't run or gives me a cut-down version?**

Neither is the case. Anthropic's content-strategy skill in the Small Business plugin treats running with no connectors as "a supported path — not a degraded one." Claude asks you to export your sales history and upload it, and it names the export by the label you will actually see in the app, so you can find the right report. If exporting isn't practical, you can paste a list of what sold and roughly when. That also works, with one caveat: Claude is to say plainly that the read from a pasted list is rougher, and then run the analysis anyway.